**Why 45 and 300 both appear in one token exchange**

The numbers 45 and 300 describe different credentials. In a sample exchange with Claude Managed Agents, the JWT that Anthropic posts to a token endpoint is valid for no more than 45 seconds after issue; this is the workload authorization grant, a beta feature. The 300 is an example value for the access token that comes back, which the agent uses with an MCP server. The 45-second ceiling applies to the grant, while the authorization server states the token's lifetime through `expires_in`.